**Q: I believe Legal Builder Hub can both assess a skill before I install it and suggest skills I haven't gone looking for. Is that so?**

Yes, and each job has its own command in Anthropic's Legal Builder Hub plugin (claude-for-legal repository):

```
/legal-builder-hub:skills-qa [skill]
/legal-builder-hub:related-skills-surfacer
```

`skills-qa` evaluates a skill against the Legal Skill Design Framework before installation. The review covers design, failure modes, trust surface and a prompt-injection heuristic scan. `related-skills-surfacer` suggests related community skills based on what you have been doing. You can invoke it directly, or it can run via a hook after a task.